**I'm new to this, so I may have it wrong, but I think PicPay's Claude plugin also has tools for everyday things like my balance and statements, not only cards and Pix. Is that correct?**

That's correct. Alongside its card, Pix and Open Finance tools, the PicPay plugin on the Claude marketplace lists five others:

- `balance_account_get`
- `statements_list`
- `bills_slips_list`
- `investments_list`
- `piggy_list`

The names refer to account balance, statements, bill slips, investments and piggy banks, which the listing's Portuguese description calls "cofrinhos". These five, together with five card tools, three Pix tools and four Open Finance tools, make up the 17 tools on PicPay's listing.